**Waiting a day after a silent file transfer failure**

Sometimes the remedy for a Claude connector that transfers no files, with no error on display, is to let a day pass and open a new session in Claude Code. That remedy fits one specific cause among several for this symptom in the experimental file transfer feature: within the past day, the MCP server answered `server/discover` with an error of the kind that stops file transfers.